`permission rules set for this session only` appears as a reason when Claude Code's `/tui` command refuses to switch renderers. It indicates that a permission update from a hook or SDK caller added deny or ask rules with the `session` destination, which the restart can't carry over. Session-scoped allow rules are an exception and don't trigger the refusal. A restart drops those allow rules, and Claude Code prompts again instead.